Priya is a first-year medical student who has been flipping between a paper atlas and a spreadsheet of notes. She wonders whether asking Claude for an anatomy explorer would produce only a mockup, something pretty that doesn't actually respond when she clicks.

Claude Academy's anatomy explorer example shows what Claude delivers: a fully functional React application carrying the visual design, interaction patterns and educational content the prompt specified. It is ready to use immediately in the artifact viewer, the dedicated window where Claude shows standalone interactive outputs beside the chat.

In that example, Claude's app toggles between full-body and brain views, shows a structure's name and function on hover, opens deeper detail on click, and filters by body system with tabs. Priya gets what she pins down, so her prompt should state her design, interaction and content choices.